**Q: After I pushed an edited `SKILL.md` as a new version of my custom Agent Skill, the helper script was missing from that version. What happened?**

If the upload contained only `SKILL.md`, that is all the new version holds. On the Claude API, each version of a custom Skill is a complete snapshot and not a delta, so files you omit are not carried over from the earlier version. Upload the whole bundle every time you update. In the Python SDK:

```python
import anthropic
from anthropic.lib import files_from_dir

client = anthropic.Anthropic()

new_version = client.skills.versions.create(
    skill_id="skill_01AbCdEfGhIjKlMnOpQrStUv",
    files=files_from_dir("financial_skill"),
)
```

Here `financial_skill` is the directory with the full file set, including unchanged scripts. The `name` in its `SKILL.md` must also match the Skill's existing name.